A root-schema reference, written `"$ref": "#"`, points back at the whole schema. In structured outputs on Claude Mythos Preview and models at version 5.5 or lower, the API accepts it outside `$defs` and `definitions`, as in this fragment:

```json
{
  "type": "object",
  "properties": {
    "child": { "$ref": "#" }
  }
}
```

Acceptance doesn't mean it works. Claude can't nest a value at that position, so the output carries an empty or invalid value there, and no error is raised.